**We moved our plugin marketplace and I edited its source in settings. Will Claude Code keep serving the old copy until I wipe `~/.claude/plugins/`?**

Claude Code handles this case on its own. When a marketplace declared in settings (under `extraKnownMarketplaces`) has a changed source, Claude Code fetches that marketplace again from the new source. Timing matters here: plugins load at session start from `installed_plugins.json` and the cache with no network access, and the check of declared marketplaces runs in the background only once the session is underway. The re-fetch is part of that background check, not of startup loading. Each fetched marketplace's `source` is recorded in `known_marketplaces.json`.